**Our secrets store holds three credentials: a Console Admin API key, an access token with the `org:admin` scope, and a key limited to one workspace. Which of them can read Claude Code analytics?**

The first two can, and the third can't. The Claude Code Analytics API, which reports an organization's daily Claude Code usage, is part of Anthropic's Admin API, so every call needs Admin API credentials. A Console Admin API key qualifies, and so does an access token that carries the `org:admin` scope. Any key scoped to a single workspace is refused, and workspace keys fall into that group. A personal key or service account key also works, provided that it is scoped to the organization.